While building an internal dashboard, a backend developer wants to sort messages from Anthropic into groups, so that a question is displayed differently from a warning. She needs to know which categories exist and whether that set is fixed.

In Anthropic's beta Compliance API, the kind of a review notice is given by `BetaComplianceReviewNoticeKind`, which is one of four types:

- `BetaComplianceReviewNoticeKindResponseRequested`
- `BetaComplianceReviewNoticeKindWarning`
- `BetaComplianceReviewNoticeKindQuestion`
- `BetaComplianceReviewNoticeKindActionTaken`

That set is not closed. Anthropic's documentation states: "New types can appear, so accept a type that you don't know." Her dashboard should therefore handle the four known kinds and also have a fallback group for any other kind, instead of rejecting a notice whose kind it does not recognize.